Trading on etoro is reviewed and confirmed inside etoro itself, in the app or on the web, even when the idea comes up during a chat with Claude. Claude directs the user there because the official etoro connector, which links an etoro account to Claude, has read-only access. Placing, closing, copying and transferring are all outside what this connector can do.